To see what Claude Code's Agent Platform (Vertex AI) wizard saved, open `~/.claude/settings.json`, the user settings file that it writes to. One exception changes that location. If the file shows no trace of the wizard's output, check whether an environment variable has redirected it to `$CLAUDE_CONFIG_DIR/settings.json`, which is the path that the wizard uses whenever `CLAUDE_CONFIG_DIR` is set.